**Surely deleting a contractors group in Claude Enterprise offboards the contractors too?**

No. When you delete a group through the Admin API (`DELETE /v1/organizations/rbac_groups/{rbac_group_id}`), everyone who was in it remains a member of their organization. Two things do change. They lose the permissions granted by the roles attached to that group, and if the group had a spend limit, that limit no longer applies to them. For your case, the contractors would still be members and would no longer be covered by the group's spend limit. Offboarding them means removing each person as a member, which is a separate operation on the member endpoints and needs the `write:members` scope. Deleting the group needs `write:rbac_groups`.